**Quick one for a feature comparison table I'm filling in: what goes in the data retention column for Claude's batch processing, and why?**

Write "not eligible for ZDR; 29-day retention." ZDR stands for zero data retention, and the Message Batches API, the feature that processes large volumes of Messages requests asynchronously, is marked as not eligible for it. The reason is that the feature requires asynchronous storage. You submit the requests, processing runs in the background, and you retrieve the results afterward. The 29-day figure matches the download window, since batch results are available for 29 days after the batch is created.